**`budget_tokens` and `max_tokens` on Opus 4.6 and earlier**

`budget_tokens` is the extended thinking budget on older Claude models, Opus 4.6 and earlier, and the Claude API requires it to be less than the request's `max_tokens`. Breaking this rule is a common mistake. A budget of 10000 is an error when `max_tokens` is 1000 and is correct when `max_tokens` is 16000:

```
# Wrong: budget_tokens must be < max_tokens
thinking: budget_tokens=10000, max_tokens=1000  -> Error!

# Correct
thinking: budget_tokens=10000, max_tokens=16000
```